A system card exists for Claude Sonnet 5, and its scope goes beyond safety testing. Along with the model's safety evaluations, it records the deployment decisions that were made for Claude Sonnet 5. A reader who opens https://www.anthropic.com/claude-sonnet-5-system-card therefore gets both topics in one document: how the model was evaluated for safety, and what was decided about its deployment.